Clusters of CITE-seq cells come from totalVI's latent space in the pipeline that Anthropic's Bio-Research plugin gives in its scvi-tools skill. Getting there after quality control means saving counts in `layers["counts"]`, keeping highly variable genes chosen with `flavor="seurat_v3"`, calling `scvi.model.TOTALVI.setup_anndata`, and training with `max_epochs=200, early_stopping=True`. The lines below finish that pipeline, `analyze_citeseq`, in the skill's totalVI reference.

```python
adata.obsm["X_totalVI"] = model.get_latent_representation()
rna_norm, protein_denoised = model.get_normalized_expression(return_mean=True)
adata.layers["totalVI_normalized"] = rna_norm
adata.obsm["protein_denoised"] = protein_denoised

sc.pp.neighbors(adata, use_rep="X_totalVI")
sc.tl.umap(adata)
sc.tl.leiden(adata)
```